**Support thread: "CloudTrail doesn't look the way I expected"**

*Question.* We run a workspace with Enterprise Frontier Safeguards (EFS, beta) on Claude Platform on AWS, using our own S3 bucket and our own KMS key. I opened CloudTrail in the bucket's region and couldn't find Anthropic assuming our roles. The key's log also shows fewer calls than the requests we sent. Is something broken?

*Answer.* Neither observation points to a fault by itself.

For the bucket, switch regions. The place to look is **Event history** in `us-east-2`, wherever the bucket lives. Find the `AssumeRole` calls into the IAM roles that your setup created. Each one should originate from the Anthropic AWS account named in your setup file, and setup files from the Claude Console name `804820989669`. Logging object reads, writes and deletes is a separate topic, covered under "Anthropic's calls in AWS CloudTrail".

For the key, don't compare counts. After a customer-managed key takes effect, CloudTrail records `Encrypt` or `Decrypt` calls on it, but not one per request. Check the caller instead. Anything that your own team didn't make should carry this value:

```
userIdentity.invokedBy = aws-external-anthropic.amazonaws.com
```

That is the AWS service principal that your key policy allows.

*Follow-up.* So Anthropic looks different in the two logs?

*Answer.* Yes. On the bucket you recognize it by an AWS account ID, and on the key by a service principal. If either log shows some other caller, contact your Anthropic account team.